`bedrock-runtime` is the only Amazon Bedrock endpoint that serves Claude Fable 5.2 and Claude Mythos 5.2. Requests there identify the model with an inference profile ID. Examples for the two models are:

```
global.anthropic.claude-fable-5-2
global.anthropic.claude-mythos-5-2
```

Claude Mythos 5.2 is further limited to organizations verified through Anthropic's verification programs.